Results from a duplicated Claude Code conversation don't flow back into the original automatically; the two proceed separately from the moment of the split. Communication between them happens only when Claude in one session explicitly sends a message to the other, which is possible where cross-session messaging is enabled. This independence applies to background copies created with `/fork`, which show up as rows in agent view (research preview).